In Anthropic's financial-services repository, the pitch-deck skill for populating investment banking PowerPoint templates ties each bullet symbol to a context. A ✓ marks included or positive items, meaning those within scope or features that are present. An × marks excluded or negative items, meaning those outside scope or features that are absent. The • symbol serves neutral lists such as general enumeration and commentary, numbering as 1. 2. 3. is for process steps and rankings, and – introduces sub-bullets under main bullets.